**`explicit_url` and `inline` shapes of `jwks`**

`explicit_url` and `inline` are two shapes of the `jwks` object on a Claude API federation issuer, an OIDC provider trusted for workload identity federation. `explicit_url` requires `url`, the fixed JWKS endpoint, and accepts an optional `ca_cert_pem`. `inline` requires `keys`, an array holding at least one JWK object, and involves no network fetch. The values shown are placeholders.

```json
"jwks": {
  "type": "explicit_url",
  "url": "<JWKS endpoint>",
  "ca_cert_pem": "<PEM-encoded CA>"
}
```